**Renaming a group that our identity provider created**

*Hi! We're a Claude Enterprise org, and a bunch of our groups were provisioned by our identity provider. Some have ugly names. I was going to loop over them and fix the names with the Claude API. Any reason that wouldn't work?*

It won't work for those groups. An RBAC Group provisioned by an identity provider has the source type `"scim"`, and such groups cannot be modified via the Claude API. The beta Update RBAC Group endpoint (`POST /v1/organizations/rbac_groups/{rbac_group_id}`) therefore cannot rename them, even in a Claude Enterprise organization. Have your loop leave out every group whose source type is `"scim"`.